**Q: Claude Code says "this session runs in the background" and won't follow up on my PR. Fix?**

Start the watch from a fresh terminal session. A watch is Claude's ongoing work on a pull request, begun after `/ship`'s review or by `/steward`, and that message means the session you're in can't start one.

1. Open a new terminal in the checkout that holds the pull request's branch.
2. Run `claude`.
3. Type `/steward` there, with any base branch that you named before.

The location matters, because a watch doesn't start unless the pull request's branch is checked out in that session.